To answer a request like "show me all users in my app's database" for a Lovable project, a Claude Code user needs access to that project's Cloud Postgres database. The same access covers running SQL queries, looking up connection info, checking the database's status and provisioning a new database. In the Lovable plugin from the Claude plugin marketplace, these database tasks are grouped under a single command, `/lovable:db`.